**Q: If I remember right, the clinical-trial-protocol skill loosens the AST/ALT limit for patients with liver metastases. Is that so?**

Yes. In the "Laboratory Values for Inclusion" table that Anthropic's clinical-trial-protocol skill (anthropics/healthcare) has Claude generate when lab requirements are complex, the liver enzymes AST/ALT must be ≤2.5 × ULN, or ≤5 × ULN if liver metastases are present. ULN means upper limit of normal. The other hepatic threshold is total bilirubin ≤1.5 × ULN.

The same table has a coagulation group with two thresholds: INR ≤1.5 and aPTT ≤1.5 × ULN. The INR limit is a plain value, while the aPTT limit is a multiple of ULN. Beyond the listed groups, the skill tells Claude to add other organ-specific parameters as relevant.